A dashboard that shows the cost at the moment a Claude Managed Agents session paused for budget needs no extra fetch. By the time the client reads `session.status_idle` with `stop_reason: budget_reached` on the session stream, it has already received the figures, because the event immediately before that idle is always the snapshot of cumulative usage and tracked list cost. A handler can keep that event and display it on the pause. Its type is `session.usage`.